A cost estimate for Claude desktop automation goes wrong if it mixes figures from different tool versions. An addition of 466–499 tokens to the system prompt, together with roughly 735 input tokens for each tool definition, doesn't describe `computer_toolset_20260801`. The 735 figure was measured with `computer_20250124`, and both numbers belong to the two earlier, beta versions of the computer use tool: `computer_20251124` and `computer_20250124`.